`/claude-api harness-audit` is a Claude Code command, added in version 2.1.335 (December 3, 2026), that finds agent harness code written for older models and proposes fixes as a diff. It looks at loop limits, sub-agents, context management, injected reminders and session-start code.

```
/claude-api harness-audit
```

Its sibling `/claude-api prompt-audit` was improved in the same version. It began flagging broad ask-first rules, always-delegate instructions and "treat earlier answers as done" lines, and it kept stop-early guidance that the model needs.